LlamaIndex's `SubQuestionQueryEngine` is a Python query engine that breaks a question spanning several documents into simpler sub-questions and answers each one separately. The Claude Cookbook notebook "SubQuestionQueryEngine" (published March 1, 2024) configures it with Claude Opus 5.5 (`claude-opus-5-5`) and two tools, `uber_10k` and `lyft_10k`, each wrapping a query engine over one company's 2021 10-K filing.

```python
response = await sub_question_query_engine.aquery("Compare the investments made by Uber and Lyft")
```

This call generated four sub-questions. Every sub-answer appears in the log behind the name of the tool that produced it, either `[uber_10k] A:` or `[lyft_10k] A:`.